**How to add a Connector in Claude**

A Connector is a pre-built integration that gives Claude instant access to a tool, database or application. Connectors run on the Model Context Protocol (MCP), the open standard for linking language models to external systems, and each one is an MCP server that Claude connects to. Anthropic suggests browsing for one as the first step for anyone who wants to try MCP.

1. **Open Claude and browse the available connectors.** Anthropic's October 31, 2025 article on MCP names these examples, among many more:
   - Notion, for workspace documentation
   - Linear, for issue tracking
   - Stripe, for payment data
   - Canva and Figma, for design assistance
   - Hubspot, for automating CRM tasks
   - Sentry, for error tracking
2. **Click to add the connector, and authenticate.** Anthropic says that each connector takes just a few seconds to configure to become part of Claude's working context.
3. **Review the permissions.** Every MCP server requests specific permissions to allow Claude to access it. You can approve the access or deny it.
4. **Revoke access whenever you choose.** An approval is not permanent, since permissions can be revoked at any time.

As an example of connectors working together, Anthropic describes adding both Notion and Linear, so that Claude can access pages in Notion and use them to update tickets in Linear.